An operator who returns a self-hosted Claude Managed Agents deployment to an older release has to adjust two names, depending on how old that release is. If the target is 0.15.0 or earlier, Docker Compose knows the server's service as `cma-onprem`, where later releases say `cma-server`. For a target of 0.14.0 or earlier, the command that later releases call `cma-server-admin` is typed as `cma-onprem-admin`. In both cases the old release's naming applies to the commands used for the rollback.